**Q: Could one organization get Enterprise Frontier Safeguards now and switch on HIPAA readiness later?**

No. On Claude Models on Google Cloud (Anthropic managed), access to Enterprise Frontier Safeguards (EFS), which is in beta, has two conditions. The organization must accept the terms, and Anthropic must hold a record that the organization doesn't process protected health information (PHI). That record is what blocks the plan, because it rules out HIPAA readiness for the organization.

How the record gets created depends on the Verification Portal. When the portal asks about PHI, follow its prompts. When it never raises the subject, ask your Anthropic account team to add the record. A company with both a Business Associate Agreement and Legacy Zero Data Retention shouldn't give this confirmation for its current organization, and should use EFS in a new one.